# Worked example: from JWT claims to an AccessToken in the MCP Python SDK

A Model Context Protocol (MCP) server written with the MCP Python SDK listens at `http://localhost:3000/mcp` (`MCP_SERVER_URL`) and sets `required_scopes` to `["mcp:tools"]`. Its auth classes are imported as follows: `MCPServer` from `mcp.server`, `AuthSettings` from `mcp.server.auth.settings`, and both `AccessToken` and `TokenVerifier` from `mcp.server.auth.provider`.

A client presents a token that has `azp` set to `demo-client`, no `client_id` claim, `sub` set to `user-1`, and `scope` set to `mcp:tools profile`.

**Verification.** With the signing key already retrieved, PyJWT checks the signature, issuer, audience and lifetime. The `exp` claim is required.

```python
claims = jwt.decode(
    token,
    signing_key,
    algorithms=["RS256"],
    issuer=ISSUER,
    audience=MCP_SERVER_URL,
    leeway=30,
    options={"require": ["exp"]},
)
```

**Mapping.** The verified claims become the object that the SDK works with.

```python
scope = claims.get("scope")

return AccessToken(
    token=token,
    client_id=claims.get("client_id") or claims.get("azp") or "",
    scopes=scope.split() if isinstance(scope, str) else [],
    expires_at=int(claims["exp"]),
    resource=MCP_SERVER_URL,
    subject=claims.get("sub"),
    claims=claims,
)
```

For this token, `client_id` falls back to `azp` and becomes `demo-client`; with neither claim it would be an empty string. `scopes` becomes `["mcp:tools", "profile"]`, `subject` is `user-1`, and `expires_at` is `exp` converted to an integer. Setting `resource` to the server URL is justified because `jwt.decode` has already confirmed that the token's audience is this server. The required scope is present.

**A second token.** Suppose the next token passes verification with `scope` set to `profile` alone. Its `scopes` list is `["profile"]`, which lacks `mcp:tools`, so the SDK answers with a `403` challenge. A token with no `scope` string gets an empty list and the same `403`.